**How do I get rid of the "no sessions token" failure in my spawned containers?**

*We've run self-hosted Claude Managed Agents for a while, with a spawn script that starts one container per work item. Since adding memory stores, the worker logs `the work item carried no sessions token` and the item fails. What's the fix?*

Forward `ANTHROPIC_WORK_SECRET` into the sandbox. That environment variable carries the per-session secret, and the SDK `EnvironmentWorker` falls back to it when servicing an already-claimed item through `handle_item()` in Python, `handleItem()` in TypeScript or `HandleItem()` in Go.

The advice changes for an in-process worker, which polls and runs in one process. If that kind of worker still logs the same line, contact support, since the other known cause is that memory on self-hosted isn't enabled for your organization.